A product manager at a furniture store has written a list of instructions for a shopping assistant. Her engineer asks two questions: should several models share the chat, and where should each instruction be written?

The `CLAUDE.md` file of the anthropics/commerce-agents repository answers both in a single design rule: "One model owns the conversation; a rule goes in a tool description, the prompt, or a skill by how often it applies."

Under that design, the conversation with the user belongs to one model. Each instruction has three possible homes: the description of a tool, the agent's prompt, or a skill, which in this repository is a flow written in a `SKILL.md` file. The deciding criterion is frequency, so the team's first step is to go through the list and ask how often each instruction applies.